Waiting a minute and having Claude send the request again is the first response to a short-lived credential failure in Claude Tag's federated agent access. Repeated failures on one connection call for more. Confirm the health and reachability of the cloud provider or authorization server behind it, and after that bring the problem to your Anthropic account team. These steps apply to HTTP 503 with the reason "credential injection temporarily unavailable; retry the request".